**Merge access to the default branch includes policy changes**

The ability to merge into a GitHub repository's default branch carries with it the ability to change or loosen that repository's approval rules. The reason is where the rules are kept: Claude Approvals, the check that reports who must approve a pull request, follows a policy file inside the repository. When reviewing who controls a Claude Approvals policy, look at the GitHub permissions that govern merging into the default branch.